**`This session has no saved transcript`**

`This session has no saved transcript` is what `claude attach` prints when Claude Code can't find the conversation for a session that was backgrounded from another conversation and stopped before running a turn of its own. Normally, opening such a session resumes that earlier conversation. In agent view (research preview), the same failure shows as a `restart this session fresh` hint below the session list. Press `Enter` on the same row again to restart the session with an empty conversation, or run this in the shell:

```bash
claude respawn <id>
```